Writing down the old Secret name gives you a way back when you switch a Helm-installed MCP tunnel in Claude Enterprise to a new connect token Secret. The switch is complete when no old pod remains and every new pod is Ready (connected to Anthropic). If readiness never comes, the old token stays active, and you set the recorded name again and apply that change. Both the switch and the fallback edit one Helm value, `tunnel.connectTokenSecret`.